Eight hundred and fifty plant-care guides need checking before a garden center relaunches its site. The draft instructions give every guide its own reader and its own reviewer, and nobody has added up what that comes to.

The job is a dynamic workflow run in Claude Managed Agents (beta): the agent writes a workflow from its system prompt and spreads the items over other agents. A run has a limit of 1,000. One agent per guide plus about one more for review lands near 1,700, well past it.

When a job with reviews could go over the limit, the system prompt should have each agent take several items:

```text
In a run, give each agent five guides. Then have a second agent review every guide, five per reviewer, and look for what the first one missed.
```

That works out to about 340 agents, with every guide still reviewed.